**Forum thread: "Do I have to use the API to get decent designs out of Claude?"**

> I'm a designer on a small team. Our engineer generates pages with Claude Opus 4.5 over the Claude API, and they look bland to me. I would rather shape the design by hand. What are my options?

**Accepted answer.** You have one route outside the API and several things your engineer can use within it.

For your own work, look at Claude Design. It gives you a canvas and design tools, and Claude generates designs there and iterates on them interactively. The getting-started article is at https://support.claude.com/en/articles/14604416-get-started-with-claude-design.

The blandness you describe has a nickname, "AI slop," which users apply to the generic patterns models can default to without guidance. Claude Opus 4.5 and Claude Opus 4.6 are strong at frontend design for complex, real-world web applications, so your engineer can start by adding guidance. Anthropic publishes a system prompt snippet in `<frontend_aesthetics>` tags for this purpose. Its motion item shows how concrete the instructions are:

```text
- Motion: Use animations for effects and micro-interactions. Prioritize CSS-only
solutions for HTML. Use Motion library for React when available. Focus on high-impact
moments: one well-orchestrated page load with staggered reveals (animation-delay)
creates more delight than scattered micro-interactions.
```

In practice, that means CSS-only animation comes first on an HTML page, the Motion library is the choice for React if the project has it, and a single staged entrance is valued above many unrelated small effects.

If the snippet leaves your engineer wanting more depth, send two pointers. A blog post on improving frontend design through skills gives a detailed guide, and the complete skill definition lives at `plugins/frontend-design/skills/frontend-design/SKILL.md` in the `anthropics/claude-code` repository on GitHub.